Each night a parking-garage operator reconciles ticket logs with a `while True` loop that calls the Messages API, runs tools and appends results to a history array. The developer is moving it to Claude Managed Agents (beta) and already has an agent definition and an environment.

Two calls take the loop's place. `client.beta.sessions.create()` (`POST /v1/sessions`; CLI: `ant beta:sessions create`) starts a session, which stores history server-side. `client.beta.sessions.events.stream()` (`GET /v1/sessions/{session_id}/events/stream`; CLI: `ant beta:sessions:events stream`) streams its events. In Python:

```python
session = client.beta.sessions.create(
    agent={"type": "agent", "id": agent.id, "version": agent.version},
    environment_id=environment.id,
)
with client.beta.sessions.events.stream(session.id) as stream:
    client.beta.sessions.events.send(
        session.id,
        events=[{
            "type": "user.message",
            "content": [{"type": "text", "text": "Reconcile last night's tickets."}],
        }],
    )
    for event in stream:
        if event.type == "session.status_idle":
            if event.stop_reason and event.stop_reason.type == "end_turn":
                break
```

The `session.status_idle` event arrives when the agent has nothing more to do. Run a test session before pointing the nightly production job at the migrated flow.